# Annotated listing: a session preview loop, one note per branch

The Python SDK code below previews `agent.message` text on the session-level stream of Claude Managed Agents (beta, header `managed-agents-2026-04-01`). A preview is partial text shown during generation. The buffered `agent.message` that follows is the authoritative record.

```python
previews: dict[str, BetaManagedAgentsAgentMessageEvent] = {}

with client.beta.sessions.events.stream(
    session.id, event_deltas=["agent.message"]
) as stream:
    client.beta.sessions.events.send(  # (A)
        session.id,
        events=[{"type": "user.message",
                 "content": [{"type": "text", "text": "List the open tasks."}]}],
    )
    for event in stream:
        match event.type:
            case "event_start":  # (B)
                snapshot = accumulate_managed_agents_event(None, event)
                if snapshot is not None:
                    previews[event.event.id] = snapshot
            case "event_delta":  # (C)
                preview = accumulate_managed_agents_event(
                    previews.get(event.event_id), event
                )
                if preview is not None:
                    previews[event.event_id] = preview
                    print("".join(block.text for block in preview.content))
            case "agent.message":  # (D)
                preview = accumulate_managed_agents_event(
                    previews.pop(event.id, None), event
                )
                print("".join(block.text for block in preview.content))
            case "span.model_request_end":  # (E)
                for event_id in previews:
                    print(f"closing preview for {event_id}")
                previews.clear()
            case "session.status_idle":
                break
```

**(A)** The prompt goes out after the stream is open, inside the `with` block. A connection opened after a model request has started gets no deltas for that in-flight event.

**(B)** `accumulate_managed_agents_event` accepts the earlier snapshot and the new event. Nothing precedes a start, so the first argument is `None`. The key comes from `event.event.id`, and `event.event.type` names the type being previewed.

**(C)** A delta identifies its target through `event.event_id`. The lookup uses `get`, which leaves the entry in place for later fragments. As in (B), the result is stored only when it is not `None`.

**(D)** The buffered event carries the same ID value in `event.id`. Using `pop` takes the entry out, so the record both replaces and closes the preview.

**(E)** Entries still present here never received their buffered event, which can happen when a turn errors or is interrupted. No further deltas are coming, so each is closed and the dictionary is emptied.